**My understanding is that Optilogic can check whether a supply chain plan holds up when conditions change, not just under steady assumptions. Is that correct?**

That is correct according to Optilogic's listing in the Claude Marketplace. The listing says Optilogic can stress-test a plan against real-world variability, and it gives three examples. Demand swings are the first. Delayed lead times are the second, where lead time is the wait between ordering goods and receiving them. Capacity shocks are the third, meaning sudden changes in how much can be produced or handled. Optilogic introduces these with "such as," so they are illustrations of the variability that it tests against and are not presented as a complete list.